Where a usage question goes depends on what it is about. Trouble with one particular cookbook calls for a GitHub issue that references the notebook, while broader help is found in the Discord community at anthropic.com/discord, and questions about the Claude API or SDK should be checked against docs.claude.com first. This three-way routing is laid out in the Issue & Contribution Guidelines of the Claude Cookbooks repository.